Developers adding Claude's computer and browser use capabilities to a product got two resources from Anthropic on May 13, 2026. One was a new demo implementation, which puts some of Anthropic's recommended practices into working form and supplies extra tools for building on computer use. The other was the written guidance that the demo accompanied, covering both small configuration changes and more advanced integration patterns. That guidance is titled "Best practices for computer and browser use with Claude."